**Quick one: I've got my Anthropic API key in an environment variable. What's the curl command to list external keys, and where does the API key go?**

Put it in the `Authorization` header as a bearer token. This call hits the beta List External Keys endpoint of the Claude API at `api.anthropic.com`:

```bash
curl https://api.anthropic.com/v1/organizations/external_keys \
    -H 'anthropic-version: 2026-10-21' \
    -H "Authorization: Bearer $ANTHROPIC_API_KEY"
```

Keep the double quotes around the `Authorization` header so that the shell expands `$ANTHROPIC_API_KEY`. The response lists the external key configs in your organization, newest first, 20 per page by default.

This form is for calling the Claude API directly. Claude Platform on AWS uses a different host with AWS SigV4 signing, and Google Cloud (Anthropic managed) uses a different host with a gcloud access token.